`signature` and `data` are the fields that identify a dropped block when measuring preserved thinking on the Claude API. Start with the `input_transformations` entry that reports the drop and follow its `path` into the request body that was sent. If the block found there is a `thinking` block, key it by `signature`. If it is a `redacted_thinking` block, key it by `data`. Identity thus comes from the block itself rather than from its location.